Last month a furniture manufacturer's history page listed more settled appeals for extra Claude usage than it does today, and the developer suspects a bug. A designer left the company in between.

That departure explains the gap. In the Claude Enterprise Spend Limits API, `GET /v1/organizations/spend_limit_increase_requests` excludes requests whose requester is no longer a member of the organization. The list returns the most recent requests first. Its `status[]` filter takes `pending`, `approved`, and `denied`, and its `actor_ids[]` filter narrows results to chosen requesters. List parameters repeat the bracketed name once per value:

```text
GET /v1/organizations/spend_limit_increase_requests?status[]=approved&status[]=denied
```

Results are paginated: pass `next_page` back as `page`, and keep the filters unchanged, because an old cursor with new filters returns a 400. The endpoint needs an Enterprise Admin API key with `read:spend_limits` and is unavailable to Claude Console organizations.